**Claude Sonnet 4.6, Opus 4.6 and Opus 4.7: click precision**

Claude Sonnet 4.6 clicks with more mechanical precision than Claude Opus 4.6, and it is more robust when screenshots require heavy downscaling. Claude Opus 4.7 narrows the gap: its click precision is roughly comparable to that of Sonnet 4.6, and its higher resolution limit means less downscaling is needed. The comparison covers models using `computer_20251124`, the beta version of the computer use tool that requires the `computer-use-2025-11-24` header. All three models support computer use only through that version.